Right after a dependency bump, a real-estate listing generator crashes with a `TypeError` before sending a single request to Claude. The traceback points at this setup code, which worked on 0.x of the `anthropic` Python SDK:

```python
import httpx
from anthropic import Anthropic

client = Anthropic(http_client=httpx.Client())
```

The project is now on 1.x, whose HTTP layer is `httpx2`, the maintained fork of `httpx`. A client from the old `httpx` package passed as `http_client=` raises `TypeError` at construction, which explains why the failure comes so early. Building the client from the fork resolves it:

```python
import httpx2
from anthropic import Anthropic

client = Anthropic(http_client=httpx2.Client())
```

An `httpx.AsyncClient` passed as `http_client=` falls under the same rule and becomes `httpx2.AsyncClient`.